A first-time contributor to Anthropic's official Ruby SDK notices that some parameter combinations come back from the server as errors. She drafts a patch that checks the request locally and strips the offending fields before sending. The "Common mistakes" list in CLAUDE.md of `anthropics/anthropic-sdk-ruby` advises against that patch. Contributors are told not to validate, hoist, merge, reorder or drop parts of a request that the caller built. The SDK transforms input only as far as the API spec specifies and passes everything else through verbatim, leaving the Claude API to return an actionable 400 when something is wrong. The options `extra_body`, `extra_headers` and `extra_query` exist so that power users can always send what they need. Her revised change drops the local check, sends the request as built and lets the server's 400 explain the problem.